**`backend.tf` for the Claude Gateway Terraform module**

`backend.tf` is the file in which the README of the Claude Gateway Terraform module for Cloud Run shows a remote state backend. The README recommends adding one for teams, so that Terraform state is shared, locked and kept out of git. Its example uses the `gcs` backend, with a placeholder for the bucket name:

```hcl
# backend.tf
terraform {
  backend "gcs" {
    bucket = "<your-tf-state-bucket>"
    prefix = "claude-gateway/cloudrun"
  }
}
```